**Halfway through an outcome I realized the charts should be quarterly. Am I locked out until grading ends? (Claude Managed Agents)**

You can speak up. While an outcome (a goal graded against your rubric) is running in Managed Agents (beta), a client may send `user.message` events to nudge the direction, and "use quarterly charts" is that kind of nudge. Steering is optional. Skip "keep going" prompts, because the agent already works until a terminal result.

Two states restrict steering. A session waiting on you (`stop_reason: requires_action`) or paused at its budget (`budget_reached`) answers a steering message with a 400. With async tools, the message is usually accepted at `requires_action`.